An Android app that authorizes with Zoom through PKCE (Proof Key for Code Exchange) first needs a random string, called the code verifier, which it later presents when exchanging the authorization code for tokens. Thirty-two random bytes are the starting material for that string in the Kotlin example from the PKCE guide of the partner-built Zoom plugin, kept in Anthropic's knowledge-work-plugins repository on GitHub. The class that produces the bytes is `java.security.SecureRandom`, and the method that turns them into text is `Base64.encodeToString` from `android.util.Base64`.

```kotlin
// Generate random verifier
val bytes = ByteArray(32)
SecureRandom().nextBytes(bytes)
val verifier = Base64.encodeToString(bytes, 
    Base64.URL_SAFE or Base64.NO_WRAP or Base64.NO_PADDING)
```